**My Word file has a few diagrams pasted into it. I thought Claude sees everything in an upload, so it can explain those too, right?**

It can't in that format. From non-PDF documents, such as your DOCX file, Claude extracts text only. When those files contain embedded images, Claude is unable to read or interpret them, so your diagrams won't be part of what it works with. Claude does analyze visual elements in PDFs of 100 pages or fewer, and it accepts standalone images in JPEG, PNG, GIF and WebP formats. Providing the diagrams in one of those forms lets Claude work with them.